**Q: If we move Claude Code to a different provider later, do we have to reconfigure every developer's laptop? We're about to pick a gateway and want to get this right.**

Not if you choose the endpoint format carefully. An LLM gateway, which sits between Claude Code and the provider, lets you change the provider in gateway configuration without touching developer machines. The condition is that the gateway exposes a single Anthropic-format endpoint regardless of which upstream it forwards to.

A gateway that exposes a provider's own format doesn't give you this. It ties the client configuration to that provider, and it changes what Claude Code sends and which defaults Claude Code applies. Switching covers providers of Claude models only; Anthropic doesn't support routing Claude Code to non-Claude models through any gateway.